**I made an MCP tunnel in our staging workspace yesterday. Today I'm creating a Managed Agents session and can't find it under Select a server. Did it get deleted?**

Check two filters before assuming that. In the Claude Console's Create session dialog box, tunnels appear at the top of the **Select a server** dropdown menu, but only those that belong to the selected workspace and have an active CA certificate. Tunnels are workspace-scoped, so make sure that the workspace picker in the sidebar is set to staging. If it already is, open the tunnel's detail page and look at **Certificates**. The tunnel appears in the dropdown menu once a CA certificate is registered and active. MCP tunnels on Claude Platform are in research preview.